**Helper arguments, Foundry base URL and scheduled tasks in Claude Desktop configuration**

Whether scheduled tasks are allowed in Claude Desktop became configurable with v2.110.0, released on 2026-09-15. The boolean is `workspace.scheduledTasksEnabled` in JSON and `scheduledTasksEnabled` as an MDM (device management) key:

```json
{
  "workspace": {
    "scheduledTasksEnabled": false
  }
}
```

Two inference settings came with that version as well. Arguments for the credential helper script are an array of strings at `inference.credential.args`, known to MDM as `inferenceCredentialHelperArgs`. The base URL for Azure AI Foundry is a string at `inference.baseUrl`, and its MDM name is `inferenceFoundryBaseUrl`.